**Q: Our MCP server appears in the Claude add-in's "Connectors" menu but says "Connection failed". Where should I look?**

Start with CORS, the rules that let the add-in make cross-origin requests to your server. Check that the server meets the CORS requirements for connectors in Claude for Microsoft 365. Where those requirements say `headers`, use the names you entered under "Headers" for that server in the Enterprise Admin Console. The same check applies when a member sees an error after selecting "Connect". If the server uses OAuth sign-in, there are two more things to verify: the authorization server must meet the CORS requirements too, and both the MCP server and the authorization server must meet the OAuth sign-in requirements.